**`user.message` for ending workflow runs, then archive or delete**

A `user.message` asking the agent to stop its workflow runs is needed whenever a Claude Managed Agents (beta) agent has runs open, because `user.interrupt` ends none of them. Next, wait until the session is `idle`, since a running session cannot be archived or deleted. Archiving then keeps the history and blocks new events. Deleting is permanent and removes the record, the events, and the sandbox.